**Worked example: from raw Zoom files to an MP4**

Suppose a Linux program has captured raw Zoom data in the way that the Zoom plugin's Raw Recording guide describes. The plugin is partner-built and lives in Anthropic's knowledge-work-plugins repository. The program holds `video.yuv`, with 640x360 frames, and `audio.pcm`, sampled at 32kHz.

Consider the video first. A subclass of `IZoomSDKRendererDelegate` received each frame in `onRawDataFrameReceived(YUVRawDataI420 *data)` and read its size from `GetStreamWidth()` and `GetStreamHeight()`. The format is I420 (YUV 4:2:0), contiguous and planar. From `GetYBuffer()` the program wrote width × height bytes, here 640 × 360 = 230,400. From `GetUBuffer()` and then `GetVBuffer()` it wrote (width/2) × (height/2) bytes each, here 320 × 180 = 57,600. One frame therefore takes 345,600 bytes.

The guide plays and converts such a file with these commands, and notes that the dimensions must be adjusted to match the actual output:

```bash
ffplay -video_size 640x360 -pixel_format yuv420p -f rawvideo video.yuv
ffmpeg -video_size 640x360 -pixel_format yuv420p -f rawvideo -i video.yuv -c:v libx264 output.mp4
```

The audio came from a subclass of `IZoomSDKAudioRawDataDelegate`, whose `onMixedAudioRawDataReceived(AudioRawData *data)` read `data->GetBuffer()` and `data->GetBufferLen()`. According to the guide, this audio is 16-bit PCM, mono, at either 16kHz or 32kHz. Its playback command uses a rate of 32000 and one channel:

```bash
ffplay -f s16le -ar 32000 -ac 1 audio.pcm
```

To produce a single MP4, ffmpeg receives both files as inputs, each preceded by its format options, and encodes the video with `libx264` and the audio with `aac`:

```bash
ffmpeg -video_size 640x360 -pixel_format yuv420p -f rawvideo -i video.yuv \
       -f s16le -ar 32000 -ac 1 -i audio.pcm \
       -c:v libx264 -c:a aac -shortest output.mp4
```